A library-cataloguing assistant has two kinds of clients: some whose retained prompts and responses go to the vendor's own Cloud Storage bucket, and some whose don't. The developer wonders which setting keeps the two groups apart.

For Enterprise Frontier Safeguards (EFS) on Claude Models on Google Cloud (Google managed), the boundary is the Google Cloud project. EFS is in beta, which Google Cloud calls Preview. On Claude Platform a workspace does this separating, but here the vendor dedicates one project to EFS end customers and uses other projects for everyone else.

A workspace ID is still needed in one place. The Python call that creates an end customer's user profile takes the default Anthropic workspace's ID as `workspace_id`:

```python
import anthropic

client = anthropic.Anthropic()

profile = client.beta.user_profiles.create(
    name="Harbor Town Library",
    policy_attestations={
        "efs_edc_20261119": {
            "type": "list",
            "eligibility_list_id": "elst_011CZkZEw1jJdr7oATSiWoB2",
        },
    },
    workspace_id="wrkspc_01JwQvzr7rXLA5AGx3HKfFUJ",
    betas=["platform-efs-attestation-2026-11-05"],
)
```